Fullstory sessions load into Claude as compact structured data, according to the Fullstory connector's listing on the Claude marketplace. The listing gives this format as the reason Claude can review sessions at scale: it can read dozens of session replays in 1 run and surface why users gave up.